An outside accountant, Devraj, is starting a review for a client that keeps its tax data in Anrok. Before he proposes using Claude for the job, he wants to know which kinds of records Claude would be able to see.

The listing for the Anrok plugin in the Claude marketplace names six. Connecting Anrok lets Claude read transactions, filings, nexus status, customers, exemption certificates and product mappings. Each kind has tools in the plugin that fetch it. `get_transaction` goes with transactions, `list_filings` with filings, `get_nexus_status` with nexus status, `list_customers` with customers, `list_certificates` with certificates, and `list_product_id_mappings` with product mappings.

Devraj checks his review plan against those six kinds. His questions concern filings, customers and their exemption certificates, and all three are on the list of what the connected plugin reads.